A bakery owner is promoting the same weekend special on Instagram, Facebook and X. She knows that one long write-up will not suit all three and asks how long each caption will run.

The canva-creator skill, part of Anthropic's small-business plugin, tells Claude to keep caption length appropriate to the channel when it drafts social copy in Stage 4. It gives three limits:

- Instagram: up to 2,200 characters
- Facebook: up to 500 characters, marked as a recommendation
- X: up to 280 characters

Her X caption therefore has to fit within 280 characters, her Facebook caption should stay at 500 or fewer, and her Instagram caption has the most room. Each caption appears inline below its calendar row, so she can check it and request rewrites before approving.